The contributing guidelines for the Bedrock edition of Anthropic's Prompt Engineering Interactive Tutorial lay out six steps for sending a pull request:

1. Fork the repository.
2. Modify the code.
3. Ensure local tests pass.
4. Commit to the fork using clear commit messages.
5. Send the pull request, answering any default questions in the pull request interface.
6. Pay attention to any automated CI (continuous integration) failures reported in the pull request, and stay involved in the conversation.